The matter-workspace skill belongs to the ai-governance-legal plugin in Anthropic's claude-for-legal GitHub repository. It manages matter workspaces, each of which keeps the context of one client or engagement separate from every other. The skill describes itself as a thin file-management layer. Its intended users are private-practice lawyers with many clients, whether they work solo, at a small firm or at a large firm, and its job is to make sure that context from one matter does not leak into another.